A release manager at an online bookseller has just finished reorganizing the team's codebases. She now needs to see which of them a Claude Tag setup is tied to and correct that from her migration script. In the Anthropic Python SDK, this is the job of the beta `repositories` sub-resource on a Claude Tag bundle, the organization resource addressed by `bundle_id`. Reading uses `retrieve`, which sends GET /v1/organizations/claude_tag/bundles/{bundle_id}/repositories. Changing uses `update`, which sends POST to the identical path. A `BetaClaudeTagBundleRepositories` object comes back in both cases. In the code, `client` is the SDK client and `params` is a dictionary of request parameters:

```python
repos = client.beta.organization.claude_tag.bundles.repositories
before = repos.retrieve(bundle_id)
after = repos.update(bundle_id, **params)
```